**Placement guide: where six Claude Platform settings belong**

Each feature below is switched on in a different place. The first four reached Claude Managed Agents on August 7, 2026.

| Goal | Where it is configured |
|---|---|
| Choose where model inference runs | `inference_geo` inside the agent's `model` object at creation, with an override available for a single session |
| Let the primary thread ask another model for strategic guidance mid-turn | A `{"type": "advisor"}` entry in the agent's multiagent roster that names the `model` to consult |
| Supply skills from GitHub | The root `.claude/skills` directory of a repository that the session mounts |
| Put a hard cap on spend | A budget on the session, or on a deployment that applies it to each session it starts |

Three conditions come with these rows. The advisor must be at least as capable as the agent's own model. Repository skills are discovered automatically at session start and are available for that session. A budget is priced at public list rates and written in cents, so "500" means $5.

The remaining two features were announced on July 24, 2026, as betas and depend on a request header.

```http
anthropic-beta: mid-conversation-tool-changes-2026-07-01
```

This header enabled adding or removing tools between turns of a conversation while preserving the prompt cache. It applied to Claude Fable 5, Claude Mythos 5, Claude Opus 4.8 and Claude Opus 5.

```http
anthropic-beta: server-side-fallback-2026-07-01
```

This one was required for the `"default"` mode of the `fallbacks` parameter. With that mode, server-side fallback applied the models that Anthropic recommends for the refusal category in question, so the request needed both the parameter value and the header.